**Q: Claude Code is suddenly refusing writes to a plain `.json` data file and calling it a settings file. It has nothing to do with settings. What's going on?**

This can happen when `permissions.blockWritesOutsideWorkingDirectories` is on and Claude Code can't work out where the `managed-settings.d/` folder leads. With that permission setting on, Claude Code blocks Claude's writes to its settings files. As long as the managed settings folder stays unresolved, every `.json` file counts as one of those settings files. The error message says so in its final sentence:

```text
While a managed settings folder cannot be resolved, any .json file counts as one.
```

Your data file is caught by that rule. The fix is to ask your administrator to check the `managed-settings.d/` folder.